# UI specification: states of a "Claude is working" label

**Purpose.** The app streams replies from the Claude Messages API, and users see no text while Claude reasons through a long request. The product wants a status line during that wait, not the reasoning itself. Thinking titles fit this case. They are short streamed descriptions of what Claude is working on, enabled with `thinking.display` set to `"titles"` and the beta `thinking-display-titles-2026-12-01`.

**Input.** Each title comes as one `thinking_delta` event and finishes with a newline. Events with an empty string can also appear:

```sse
event: content_block_delta
data: {"type":"content_block_delta","index":0,"delta":{"type":"thinking_delta","thinking":""}}

event: content_block_delta
data: {"type":"content_block_delta","index":0,"delta":{"type":"thinking_delta","thinking":"Outlining the bulk copy and change capture step.\n"}}
```

**States.**

| Situation | What the label does |
| --- | --- |
| No title has arrived | Shows the app's own indicator, because a thinking block may have no titles at all |
| A title arrives | Displays it |
| Another title arrives | Replaces the earlier one, since a block may have several and the latest is the one to show |
| The `thinking` string is `""` | Ignores the event |
| Titles go quiet | Reports no failure, because titles can end before the reasoning does |

**Progress during quiet periods.** To keep something moving on screen after the titles stop, add an estimated token count to the same stream.

**Prohibited behavior.** The label treats a title as display text only. It must not search titles for keywords, count them to infer a step number, or assume a language, because the wording, number and language of titles can all change.